**Pre-launch checklist for a tool that pulls Claude token usage**

Work through these items before shipping an integration built on the legacy Usage and Cost API.

1. **Right API.** The legacy API is supported for Claude Console organizations and is unavailable to Claude Enterprise organizations. For a new integration, or for Claude Platform on AWS, use the Usage and Cost Analytics API (beta).
2. **Right endpoint.** Token consumption comes from `/v1/organizations/usage_report/messages`, with breakdowns by model, workspace and service tier. Confirm that your schema has room for four token kinds (uncached input, cached input, cache creation, output) and for server-side tool usage such as web search.
3. **Smoke test passes.** With an Admin API key in `ANTHROPIC_ADMIN_KEY`, this call returns seven days of daily usage:

```bash
curl "https://api.anthropic.com/v1/organizations/usage_report/messages?\
starting_at=2025-01-08T00:00:00Z&\
ending_at=2025-01-15T00:00:00Z&\
bucket_width=1d" \
  -H "anthropic-version: 2026-10-21" \
  -H "x-api-key: $ANTHROPIC_ADMIN_KEY"
```

4. **The tool names itself.** Send a `User-Agent` header holding the app name, version and URL, in the form `User-Agent: YourApp/1.0.0 (https://yourapp.com)`. Anthropic uses it to understand usage patterns.
5. **Key pickers use IDs.** If users can choose API keys, fetch the IDs from the List API Keys endpoint. Each chosen ID becomes its own parameter: `api_key_ids[]=apikey_01Rj2N8SVvo6BePZj99NhmiT&api_key_ids[]=apikey_01ABC123DEF456GHI789JKL`.
6. **Workspace pickers use IDs too.** The List Workspaces endpoint returns them, and the Claude Console also shows them. Repeat the parameter once per workspace: `workspace_ids[]=wrkspc_01JwQvzr7rXLA5AGx3HKfFUJ&workspace_ids[]=wrkspc_01XYZ789ABC123DEF456MNO`.
7. **Credential scope.** Filtering by workspace still requires an organization-level credential. A key scoped to one workspace cannot call this endpoint.